**AnthropicVertex and GoogleCloud client names**

`AnthropicVertex` is an example of an SDK client name that contains `Vertex`, and a name like that in your code means you use Claude Models on Google Cloud (Google managed), the service where Google operates the Claude models on Agent Platform, formerly Vertex AI. A client name that contains `GoogleCloud` indicates the Anthropic managed service instead, where Anthropic operates the Claude API.